The `name` and `description` fields of an agent have a specific reader in a Claude Managed Agents multiagent session (beta): the coordinator, the agent that delegates. It uses them to pick whom to spawn from its roster, the list of agents it may call. Write them to say what the agent is good at and what to hand it, as in this Python SDK example:

```python
test_writer = client.beta.agents.create(
    name="Test writer",
    description="Writes and runs tests. Give it the module path, the behavior to pin down, and the test command; it adds test files, runs them, and reports results with output.",
    model="claude-sonnet-5-6",
)
```